**Fail-closed hooks in the Agent SDK: possible?**

Yes. Set `onFailure: "block"` in TypeScript, or `on_failure="block"` in Python, on the hook matcher, the entry that pairs a pattern such as a tool name with your callbacks. A callback that throws or returns invalid output then blocks the action, whereas by default the action proceeds on most events. You need TypeScript Agent SDK v0.3.317 or later, or Python Agent SDK v0.2.177 or later.

Six Claude Agent SDK events don't always block with the option set. `Stop`, `SubagentStop`, `TaskCompleted` and `TeammateIdle` ignore it. A `PermissionRequest` block counts only if it arrives before your `canUseTool` callback answers. On `PostToolUse`, the tool has already run, so there is no call left to stop.